# Message lookup: what you see during EFS storage setup and how to respond

Find the text on your screen, then follow its entry. All four entries concern customer-owned storage, the Enterprise Frontier Safeguards (EFS, beta) option that keeps Sealed Safety Data in your own bucket, here on Cloud Storage.

## `storage_not_ready`
*Where:* a 503 error from Messages API requests to the workspace, on Claude Platform, while you confirm that objects arrive.
*Response:* wait a minute and send the request again.

## "One or more URLs matched no objects."
*Where:* output of `gcloud storage ls` on the bucket's `slab/` folder after you send test requests.
*Response:* if the command still stops with this message, contact your Anthropic account team. An **Active** status doesn't overrule the empty listing, since that status can show before objects arrive.

## Failed last check
*Where:* the Claude Console. In the Admin API, it is `status.healthy` set to `false` on the External Storage, Anthropic's record of your bucket, when the status is `available` or `active`.
*Meaning:* the bucket didn't pass its latest check. The absence of this label is weaker evidence, because `healthy` can remain `true` after a bucket stops working. Keep watching for new objects under `slab/`.

## Case review by: anything other than My organization
*Where:* the workspace's side panel on the Workspaces page of the Claude Console, after you attach the bucket with the Admin API.
*Meaning:* **My organization** is the confirmation that Anthropic Human Review is off, and turning it off can take up to 2 hours.
*Response:* if the field doesn't read **My organization**, contact your Anthropic account team before you send real traffic.